**Q: My understanding is that commands run by the agents in the Claude Cookbooks `pr_review_crew` recipe can't reach the network or see my API key. Do I have that right?**

You do. In the `pr_review_crew` recipe, "Unblocking code review with the Claude Agent SDK", a shell prefix runs every command in a bubblewrap jail with no network and no API key. The recipe's own test runs use that same jail, so agent commands and the code-driven test runs share one kind of confinement. The jail is one of three controls in the recipe. The other two are a `PreToolUse` hook, which refuses reads outside the session's folders and edits to tests, and auto mode, which reviews the riskier calls.